**Separate OIDC and SAML Okta apps for Claude**

Some organizations configure two Okta apps for Claude, one for OIDC and one for SAML. When such an organization resolves an Okta SSO/SCIM email mismatch, which affects Enterprise plans and Console organizations using SCIM provisioning, the email attribute mappings must be aligned in both apps. Claude matches single sign-on logins to provisioned seats by exact email string, so each app's mapping matters.